**Network engineer question: our proxy uses different egress IPs per destination host. Which Claude hosts should I check before an owner enables the Enterprise allowlist?**

Look at `bridge.claudeusercontent.com` alongside `claude.ai` and `api.anthropic.com`. Four features connect through the bridge host: Claude in Chrome, Cowork, Remote Tools, and work across apps in the Office add-ins.

The Claude Enterprise IP allowlist (beta) compares each covered request's public IP address with the organization's list. If your proxy sends `bridge.claudeusercontent.com` out through a different address from the one it uses for `claude.ai` and `api.anthropic.com`, that additional address must be on the list too.